**Q: How do I detect in code that the sandbox failed to start, and why does my TypeScript Agent SDK script crash right afterward?**

When an enabled sandbox fails its startup check, `query()` in the TypeScript Agent SDK reports a `result` message whose `subtype` is `"error_during_execution"` and whose `errors` field holds the reason. The crash comes next: a single message `query()` call throws after yielding the error result. Wrap the `for await` loop in a try block to continue past the failure.

```typescript
import { query } from "@anthropic-ai/claude-agent-sdk";

try {
  for await (const message of query({
    prompt: "Build my project",
    options: { sandbox: { enabled: true } }
  })) {
    console.log(message);
  }
} catch (error) {
  console.log(`Session ended with an error: ${error}`);
}
```

To run unsandboxed instead of stopping, set `failIfUnavailable: false` in the `sandbox` option.